To sidestep a slow name lookup, a developer at a greenhouse-supply wholesaler typed the mail machine's numeric address into the configuration of a self-hosted Claude Managed Agents server. The certificate on that machine lists only `smtp.example.com`, and the server log now reports `the certificate is not valid for the configured host`.

The `mail.host` setting, which names the mail server, has to be a name that appears on the mail server's certificate. Any other way of reaching the same machine produces this settings error. The developer sets `mail.host` to `smtp.example.com` and restarts the Managed Agents server. An untrusted issuer is a separate problem with its own text, `the certificate is signed by an authority this host does not trust`. Both messages also show up in the output of the `check-mail` command.